# Decision guide: is this name available for a Claude Code marketplace?

The `name` in a Claude Code `marketplace.json` file can't be a reserved name. Four questions screen out several groups of them.

**1. Is it an official marketplace name?** These are `claude-code-marketplace`, `claude-code-plugins`, `claude-plugins-official`, `anthropic-marketplace`, `anthropic-plugins`, `agent-skills`, `anthropic-agent-skills`, `life-sciences`, `knowledge-work-plugins`, `claude-for-legal`, `claude-for-financial-services`, `financial-services-plugins`, `first-party-plugins`, and `claude-tag-plugins`. You can use one only if the marketplace is fetched from a `github` or `git` marketplace source under `github.com/anthropics/`. A marketplace source is the object that says where the marketplace file comes from.

**2. Is it a community or plugin directory name?** The community names are `claude-community`, `claude-plugins-community`, and `healthcare`. The directory names are `anthropic-plugin-directory` and `claude-plugin-directory`. The same `github.com/anthropics/` exception applies to both groups.

**3. Is it a respelling of a reserved name?** Claude Code v2.1.280 and later treat a name as reserved when it differs from a reserved one only by a trailing dot, or by a symbol other than an underscore standing in for a hyphen. For example, `claude.code.plugins` is read as `claude-code-plugins`. The add fails with `is another spelling of "<reserved>", a reserved marketplace name`, and an existing registration under such a name no longer loads.

**4. Does it begin with `claudeai-`?** That prefix belongs to marketplaces hosted on claude.ai. For any other marketplace, `claude plugin marketplace add` answers `Cannot add marketplace "<name>": names starting with "claudeai-" are reserved for marketplaces hosted on claude.ai`.

Ordinary-looking words appear in these lists, so a team that builds industry plugins should check `healthcare` and `life-sciences` before it settles on a name. Further reservations exist beyond these four, including names that impersonate an official marketplace.